A community choir's director wants a tool that orders songs for a rehearsal and lets her read how the order was chosen. Her son is writing it in Go and needs one full request to start from.

Adaptive thinking fits: Claude decides when and how much to reason. With the Anthropic Go SDK and Claude Opus 5.6, the request has three steps, which are to declare the adaptive config, build the params and call `client.Messages.New`.

```go
adaptive := anthropic.ThinkingConfigAdaptiveParam{Display: anthropic.ThinkingConfigAdaptiveDisplaySummarized}
params := anthropic.MessageNewParams{
    Model:     "claude-opus-5-6",
    MaxTokens: 16000,
    Thinking:  anthropic.ThinkingConfigParamUnion{OfAdaptive: &adaptive},
    Messages: []anthropic.MessageParam{
        anthropic.NewUserMessage(anthropic.NewTextBlock("Order these six songs for a 90-minute rehearsal: ...")),
    },
}

resp, err := client.Messages.New(context.Background(), params)
if err != nil {
    log.Fatal(err)
}
```

`Display` is what lets the director read the reasoning, because Claude Opus 5.6 omits thinking text by default. In `resp.Content`, the `ThinkingBlock` items precede the `TextBlock`.